# How to inspect MCP support at startup with the TypeScript Agent SDK

An application that uses MCP servers can learn two things from `SDKSystemMessage`, the Agent SDK's init message: which servers the session has, and which protocol behaviors Claude Code supports for SDK MCP servers, the servers that run in-process in your application.

**1. List the servers.** Every `mcp_servers` entry carries a `name` and a `status`. An optional `source` says where the server's definition came from, with the same values as the `source` field of `McpServerStatus`. It requires Agent SDK v0.3.274 or later.

**2. Read the capabilities.** The `capabilities` array names the protocol behaviors this Claude Code CLI implements. Check it for the behavior you need in place of comparing `claude_code_version` strings. CLIs before v2.1.205 don't send the array, and since the set is open, unknown values should be ignored.

```typescript
if (message.type === "system" && message.subtype === "init") {
  for (const server of message.mcp_servers) {
    console.log(server.name, server.status, server.source ?? "(no source)");
  }
  const caps = message.capabilities ?? [];
  const liveTools = caps.includes("sdk_mcp_tools_list_changed");
  const manifests = caps.includes("sdk_mcp_manifests");
}
```

**3. Decide whether to add tools mid-session.** When `sdk_mcp_tools_list_changed` is present, a `tools/list_changed` notification from an SDK MCP server makes Claude Code list that server's tools again. A tool that the server adds during the session then reaches Claude.

**4. Note manifest support.** `sdk_mcp_manifests` means that the `initialize` control request accepts `sdkMcpServerManifests`, which are MCP handshake results captured from your in-process SDK MCP servers.

Claude Code advertises both MCP capabilities in v2.1.286 or later.